**Subagents and side jobs in Claude Code 2.1.318**

Claude Code, Anthropic's agentic coding tool, can hand part of a job to a subagent, a secondary agent that works alongside the main conversation. Version 2.1.318 changed three aspects of how subagents behave and gave mods a new control over side jobs.

The first change concerns flagged messages. Claude Code has a setting named "Switch models when a message is flagged". When that setting is "Ask each time", a subagent in 2.1.318 stops. It does not switch to another model.

The second change concerns long shell commands. A background subagent now moves a shell command to the background once it has run for 3 minutes, and it does so on all providers. The purpose is to keep the prompt cache from expiring while the command is still running.

The third change also involves the prompt cache, but it applies to fewer setups. On Bedrock, Vertex or Foundry, or with telemetry turned off, a subagent's progress summary can now wait for the subagent's pending response when the prompt cache is cold. That wait can last up to 5 minutes.

Side work started by a mod gained an option in the same release. A mod's `$.model.fork` now accepts `effort`, which lets a quick side job run at `low` regardless of the effort level that the session itself uses. The result of the fork reports the effort that was sent, so the mod can see which level went out with the request.